**Still learning the platform names. I have a browser agent running on Claude Mythos 5. Are there places where that pairing isn't offered?**

Yes, three platforms leave Claude Mythos 5 off their lists for the browser use tool: Amazon Bedrock (bedrock-runtime), Claude Platform on AWS, and Microsoft Foundry (hosted on Azure). Bedrock-runtime is the easy one to misread, because it does list Claude Mythos 5.2 and Claude Mythos 5.1. The other two list no Mythos model at all.

Claude Mythos 5 is listed for the tool through the Messages API on the Claude API, Claude Models on Google Cloud (both Anthropic managed and Google managed), Microsoft Foundry (hosted on Anthropic), and Amazon Bedrock, which has its own list apart from bedrock-runtime.